**How to point a vault credential at a new OAuth client in Claude Managed Agents**

Vaults, a beta feature of Claude Managed Agents, store an end user's credentials for third-party services. Requests need the beta header `managed-agents-2026-04-01`, whichever model the agent uses, since vaults are in beta on every model.

Each credential has a key: `mcp_server_url` for an MCP credential, or `secret_name` for an environment variable credential. Secret values can be updated in place, but the structural fields `mcp_server_url`, `secret_name`, `token_endpoint` and `client_id` are locked after creation. Changing the `client_id` of an `mcp_oauth` credential therefore takes a replacement.

1. Archive the old credential:

   ```
   POST /v1/vaults/{id}/credentials/{cred_id}/archive
   ```

   This call purges the secret payload of that one credential.

2. Create the new credential with the same `mcp_server_url`. Archiving released the key, so the replacement is free to take it.

3. Check the result by listing the vault's credentials. The list is paginated and ordered newest first. The old credential is hidden unless you pass `include_archived=true`; with that parameter it appears, and its key is still readable, which shows what server it belonged to.

Use the credential-level endpoint for this job. The vault-level call, `POST /v1/vaults/{id}/archive`, cascades to all the credentials in the vault and would purge the user's other secrets as well.